Rosa maintains a billing service and wants a small script to check every shell command Claude Code is about to run. She has the checking logic written but doesn't know how the script tells Claude Code "go ahead" or "stop."

What she needs is a hook: a user-defined command that Claude Code runs automatically at a point in its lifecycle, here `PreToolUse`, which fires before a tool call. The script answers through its exit code. When the run finishes, Claude Code reads that code to decide whether to continue with the triggering action, such as a tool call or a prompt.

There are three outcomes. Exit 0 is success. Exit 2 is a blocking error, which stops the action on events that can block. Any other code, or a failure such as not starting, is a non-blocking error, and the action normally proceeds. JSON printed to stdout can change the outcome.